Nooks is a plugin listed in the Claude marketplace, at claude.com/marketplace/plugins/nooks, and it can be added to Claude from that page through an "Add to Claude" link. The listing gives the product this description: "Nooks is the Revenue Agent Platform where human sellers and AI agents work together to drive pipeline and win more deals." The wording comes from the listing itself and states how Nooks is presented to Claude users.